# Worked example: following a long refactor in the Claude Desktop Code tab

Priya starts a local session in the Code tab of Claude Desktop on her Mac and asks Claude to refactor a large module.

Some of the work runs in the background, so she opens the **Background tasks** pane, which becomes available once a session has background work. It shows what is running inside this session: subagents, background shell commands, and dynamic workflows. Clicking an entry lets her see its output in the subagent pane or stop it.

One function in the diff puzzles her, but she doesn't want to pull the main conversation off course. She presses **Cmd+;** to open a side chat, a separate place to ask Claude about the session. On Windows the shortcut is **Ctrl+;**, and typing `/btw` in the prompt box also opens one. The side chat can read everything in the main thread up to that point, so she has no background to explain. Its answers aren't added to the main conversation automatically. She closes it and returns to the session. The same feature works in SSH, WSL, and cloud sessions.

The conversation has grown long. If context filled up, Claude would summarize the conversation automatically and continue working. Priya prefers to free space ahead of the next step, so she triggers the summary early:

```
/compact
```

She then switches to a different session. Because she isn't viewing the refactor session when it finishes its task, the desktop app sends an OS notification. Had the session belonged to a project, she would have received the project's notifications instead.